**Claude Fable 5.2 declined and the conversation just ended there**

*Our Go support bot on `claude-fable-5-2` refused one message in testing, and nothing else happened. No second model, no answer. Did I break something?*

Nothing is broken. Refusal fallbacks, which let another model answer after a decline, are opt-in. Until you configure them, a refused Claude Fable 5.2 request simply stops. Opting in by default is the recommendation for `claude-fable-5-2` code.

The Go SDK gives you two routes. The server-side `Fallbacks` parameter, a beta used on `client.Beta.Messages.New`, is documented only for the Claude API and Claude Models on Google Cloud (Anthropic managed). Anywhere else, register the client-side middleware from `lib/betafallback`. If your client has a `bedrock.With...` or `vertex.With...` option, that middleware must precede it in `anthropic.NewClient`, or it silently does nothing.